Whether a designed protein actually binds its target is settled by laboratory assays, run in-house or by a contract laboratory, and model scores do not count as proof. An organisation making this commitment also promises that no sequence is ordered, expressed or tested until a protein scientist has reviewed the panel, searched the sequences against known proteins and checked them with a structure predictor that the session did not use. These terms, which treat all outputs as computational predictions, are part of the Binder Gauntlet use case template in Anthropic's anthropics/life-sciences repository.